Splitting along contract lines is one way a company ends up with several Claude Enterprise organizations, each a separate boundary around members, groups, settings, and data. It applies when business units need separate contracts with Anthropic; separate cost centers on one bill do not qualify. The company runs one organization per contract and treats each as its own rollout, so the five rollout decisions repeat for every organization.